Building robust classifiers and teaching future models to avoid undesirable behaviors were the goals Anthropic gave for gathering feedback from trusted partners about how a browser-using AI gets used, where it falls short and what safety issues arise. Developers creating browser-using agents on Anthropic's API were also meant to benefit, since Anthropic wanted to pass its lessons on to them. The vehicle for this feedback was the pilot of Claude in Chrome, announced in August 2025.